**Q: Will reddit-ads-budget-pacing adjust my Reddit budgets?**

It won't. The reddit-ads-budget-pacing skill, part of the Reddit Ads Optimizer – Automations.app plugin in the Claude marketplace, works without changing spend. What it does is review two things about your Reddit Ads: delivery and marginal efficiency, meaning the efficiency of additional spend rather than the average across the whole budget. This fits the design of the plugin overall, whose nine skills are all read-only. If the review suggests that a budget should move up or down, the skill leaves that change to you.